Pasting the local viewer address into a second browser, after the first has already opened it, does not bring up the Claude Managed Agents session, and neither does first opening it three minutes after it was printed. Only one use is allowed, inside a two-minute window, though refreshing the original tab is permitted. Another viewing location calls for a new run of the Anthropic `ant` CLI command that printed the address, `ant beta:sessions connect <session-id> --web`.